**After a long back-and-forth, should I just tell Claude to go edit my experiments file?**

Preview the edits first. AI Fluency for Scientists (beta), a Claude Academy course, splits this into two messages in the same chat. The first asks Claude to show the proposed changes so you can decide whether you agree:

```
Let's actually change these experiments based on the most useful insights from this conversation. Recommend specific changes to the experiments based on that approach. Show me a table: the old experiment, the new experiment, and why you would change it.
```

Once you have read the table and agree with it, the second message tells Claude to write the changes:

```
I agree with your changes. Go ahead and update the file.
```